The `assets/` directory is one of the optional folders of bundled resources that a Claude skill can carry next to its required SKILL.md file. The skill-creator skill, part of the financial-analysis vertical plugin in Anthropic's financial-services GitHub repository, defines it as the place for files that are not intended to be loaded into context. Those files are instead used within the output that Claude produces. Its guidance is to include an `assets/` directory when the skill needs files that will appear in the final output.